**Which Zoom Layers mode needs resize handling?**

Repositioning and resizing drawn participants and images after the Zoom meeting window changes size is the app's job in only one of the Layers API rendering modes. Camera Mode needs no such handling, since its `renderTarget`, the pixel area it draws into, stays fixed. According to the Layers API reference in the Zoom plugin (anthropics/knowledge-work-plugins), the mode that carries this requirement is Immersive Mode of the Zoom Apps SDK, which covers the whole meeting view.